The Microsoft 365 connector can be approved from inside Claude by a Microsoft Entra Global Administrator who has a Claude account:

1. Open the Connectors directory (claude.ai/customize/connectors), select **Microsoft 365**, and select the button that connects the account, such as **Connect** or **Add**.
2. Choose **Work or school account** if asked, and sign in with the administrator account.
3. Review the permissions Microsoft lists, select the checkbox that consents on behalf of the organization, and accept.

The administrator's account is then connected, and other people in the tenant can connect without being asked to approve permissions.